Developers who want a compact example of one agent loop to study and borrow from can find code showing tool search, budgets and a write gate, along with parallel batches of tool calls, skills loaded on demand and a verifier that is optional. The code is in `reference_loop/loop.py`, which is included in the single agent loop kit that Anthropic published on GitHub.